The `rfq-to-quote` skill in Anthropic's Claude for Manufacturing plugin places step 6 ahead of step 7 on purpose. Step 6 collects cost history, routings and operation actuals; step 7 is the design step, which builds an internal CAD estimating model. The skill gives its reason for the order: where a routing for the current revision or trustworthy actuals already exist, the model serves as a cross-check and is not the basis of the quote.